**Total beginner with Claude Managed Agents. The upload call in Go doesn't mention a session at all, so where do I connect my file to one?**

The connection happens when you create the session. Mounting, which places the uploaded file at a path in the session, is done through `Resources` in `client.Beta.Sessions.New`. With the Anthropic Go SDK, each entry is a union, and the `OfFile` variant holds the upload's ID and the path:

```go
session, err := client.Beta.Sessions.New(ctx, anthropic.BetaSessionNewParams{
    Agent: anthropic.BetaSessionNewParamsAgentUnion{
        OfString: anthropic.String(agent.ID),
    },
    EnvironmentID: environment.ID,
    Resources: []anthropic.BetaSessionNewParamsResourceUnion{{
        OfFile: &anthropic.BetaManagedAgentsFileResourceParams{
            FileID:    file.ID,
            MountPath: anthropic.String("/data.csv"),
        },
    }},
})
```

`file.ID` comes from `client.Beta.Files.Upload`. `FileID` is assigned directly, while `MountPath` is wrapped in `anthropic.String`. For a session that's already open, attach files with `client.Beta.Sessions.Resources.Add`.